**The session gave up after three tries**

Kofi, a backend developer, signs in to Claude Code with an API key and works on an Opus model. He configured a generous number of retries:

```bash
export CLAUDE_CODE_MAX_RETRIES="15"
claude
```

One busy afternoon the session stops after only three failures and shows "Repeated 529 Overloaded errors". He wonders whether his setting was ignored.

`CLAUDE_CODE_MAX_RETRIES` sets how many times Claude Code retries failed API requests (default: 10), but retrying can end earlier on `529` errors, which signal that the API is overloaded. With an API key on an Opus model, for example, Claude Code stops at the third `529` and shows that message.

What helps Kofi is a fallback model, a second model for Claude Code to use. When one is set, Claude Code switches to it rather than showing the error.